Proofreading onboarding slides for an aquarium-care chatbot, Callum pauses at a row with two identical green ticks. The row describes the capability that lets the bot show hobbyists the care-sheet passage behind each tip, and the ticks stand for zero data retention (ZDR) and HIPAA.

The capability is citations, which the Claude Messages API returns when a `document` block has citations enabled. Identical ticks lose a detail, because the two data handling statuses differ in one respect:

| Item | Status for citations |
| --- | --- |
| Zero data retention | Eligible, with restrictions that apply to Covered Models |
| HIPAA | Eligible |

HIPAA is listed without a qualifier. ZDR carries the restriction for the models designated as Covered Models. Callum replaces the ticks with this wording and adds that both statuses apply to the `/v1/messages` endpoint.